**Composability in Claude skills**

Composability is one of three core design principles in Anthropic's "Complete Guide to Building Skills for Claude", alongside progressive disclosure and portability. It rests on the fact that Claude can load multiple skills simultaneously. The guide draws this advice for authors: "Your skill should work well alongside others, not assume it's the only capability available." A skill here is a folder containing a `SKILL.md` instruction file.